`${CLAUDE_PLUGIN_ROOT}/scripts/<name>` is the form for referencing an executable kept in a plugin's `scripts/` directory from the plugin's skills, hooks, or MCP server configs. Use it in plugins that you distribute through organization settings on claude.ai, where executables belong in a directory other than top-level `bin/`. By default, claude.ai rejects a plugin that has a top-level `bin/` directory, and `scripts/` is one example of an alternative location.